**Which installation setting a member gets for an organization-owned Plugin**

A member of a Claude Enterprise organization receives the organization-wide installation setting for an organization-owned Plugin, except when one of their RBAC Groups has a setting of its own for it. That organization-wide value is either set on the Plugin itself or taken from its plugin marketplace's default. The Plugins API exposes it on the Plugin object as `organization_installation_preference`. Claude Platform (Claude Console) organizations and those with HIPAA readiness enabled cannot use the Plugins API.